Yuki tagged a release of her Claude Code plugin `secrets-vault`, yet a colleague can't find the tag on the shared remote. Scrolling back, she sees this line followed by a `git push` command:

```
Created tag secrets-vault--v2.1.0
```

The output of `claude plugin tag` tells her how far the run went. Any successful run prints the `Created tag` line with the tag name. A run with `--push` additionally prints `Pushed to origin`. A run without `--push` prints the `git push` command for the maintainer to execute, which is what Yuki got.

She runs the printed `git push` command to send this tag. For later releases she uses `claude plugin tag --push` from the plugin directory, with an `origin` remote configured, and looks for `Pushed to origin`.